When a check fails on a pull request, the logs Claude can read depend on the host. For GitLab, Bitbucket, and Azure DevOps repositories, the only readable logs come from GitLab CI/CD, Bitbucket Pipelines, and Azure Pipelines, and Claude is able to re-run some GitLab jobs and Azure builds. For GitHub repositories, it goes through GitHub Actions logs and starts failed jobs again. This happens during a watch, the continuing pull request work that Claude Code's `/ship` and `/steward` commands begin.